The Summary tab, reached at `report.html#tab=summary`, belongs to the full eval report viewer used with the `/claude-api hillclimb` loop. Its content is exactly the status table, the round-by-round record of changes, scores, performance and cost for the Claude app under test. The tab makes that table sortable and puts the diff drawer, which shows what a round changed, one click away.